An on-call assistant running Claude Opus 5.6 reacts to an alert by making two calls together: one fetches the last error lines in under a second, and the other scans a week of logs for several minutes. The engineer wonders why the fast answer never seems to reach Claude early.

With ordinary tool calls on the Messages API, Claude receives no results until the slow tool returns. That includes results from quicker tools called at the same time, so the error lines sit behind the scan. Async tools remove the holdup. The app returns the error lines as a normal `tool_result` and answers the scan with a `tool_result` whose `status` is `"running"`. Claude can start on the errors, and the scan's output comes in a later message. The feature is stable on select models.